A campsite booking service runs its content generator as a short scheduled task. The task submits prompts to Claude for pitch descriptions through the Message Batches API and then exits. On the next run, it has nothing that points to the submitted work.

The missing piece is the batch's id. A Message Batch can take up to 24 hours, which may be far longer than the process lives. In the Anthropic Rust SDK, the id is on the value that `create` returns:

```rust
let batches = client.messages().batches();
let batch = batches.create(requests).await?;
println!("Created {}", batch.id); // store it
```

The developer writes `batch.id` to the service's database right after this call. A later run loads the id, passes it to `batches.retrieve` to see whether `processing_status` has reached `MessageBatchProcessingStatus::Ended`, and then passes it to `batches.results` to fetch the descriptions.